**The "Not copied to your storage" option**

**Not copied to your storage** is an option under **Safety Case and Transcript storage** in the Claude Console. For a workspace on Enterprise Frontier Safeguards (EFS, in beta), it stops only Transcripts and Safety Cases from going to your customer-owned Amazon S3 bucket. If that bucket still receives Sealed Safety Data, stop after making this selection. Don't continue to the later retirement steps of deleting the storage destination or removing Anthropic's access.